**Our Agent Skill went live last week. I assumed Anthropic's Skills API would report usage back to me, so I planned no instrumentation. Problem?**

Yes. Usage analytics are not currently available through the Skills API. To know which Skills are included in requests, implement logging in your own application and record the Skills that each request carries.

That logging supports one part of the monitor step for a deployed Skill, which is tracking usage patterns. The other two parts are collecting feedback from users and rerunning evaluations periodically. The reruns catch drift or regressions as workflows and models evolve, and declining scores are a signal to update the Skill.